A restaurant chain's agent reorders supplies through a vendor's desktop program. The developer wants a manager to sign off only on purchases, so she looks for a "purchase" action to intercept and finds none.

In the computer toolset, a beta feature of the Claude Python and TypeScript SDKs, approvals go through `confirm`, a callable passed to the driver that operates the desktop. It receives the tool and its input, and it does not receive the screen. A purchase or a sent message arrives as an ordinary `left_click`, `type`, or `key` call.

She therefore has to choose which tools need approval based on the applications Claude can reach on the desktop. Her desktop has an ordering program where one click can spend money. Asking only about keyboard input would let that click through, so her `confirm` should ask a person about the click tools as well.